Several times as many output tokens, or extra calls in a loop, can cancel a speed advantage on the Claude API. A model may start sooner and write more quickly, yet have so much more to write that the task ends no earlier. This caveat applies to choosing a smaller Claude model, which usually has the shorter time to first token (TTFT) and the higher output speed.